"You sent me a page of chatbot instructions," writes the editor of a regional newspaper. She had asked her developer how Claude Fable 5.1 was tested for safety before the paper lets it draft weather and sports roundups. The developer had searched for the word "system" and forwarded the first link.

Anthropic publishes two separate documents with similar names for Claude Fable 5.1.

- The system prompt page shows the prompt that the model uses on claude.ai and the Claude apps: https://platform.claude.com/docs/en/release-notes/system-prompts/claude-fable-5-1
- The system card reports safety evaluations and deployment decisions: https://www.anthropic.com/claude-fable-5-1-mythos-5-1-system-card

A question about safety testing calls for the second link, so the developer sends the system card. He warns the editor that its title names two models, because the same card covers Claude Mythos 5.1 too.